**Decision guide: repeating a request in Anthropic's beta API**

Several endpoints in Anthropic's beta API define what a repeated request does or say when not to resend. The first three cases concern Claude Tag Bundles, where a Bundle Target records a Bundle's attachment to a Slack channel or workspace. The last two concern sessions and their sandboxes.

**You are unsure whether a Bundle is attached.** Calling Attach Bundle (`POST /v1/organizations/claude_tag/bundles/{bundle_id}/targets`) for a channel or workspace that already has the Bundle returns the Bundle Target that exists.

**You detached a Bundle and sent the call again.** Detach Bundle (`DELETE /v1/organizations/claude_tag/bundles/{bundle_id}/targets/{target_id}`) returns 404 on a repeated detach.

**A lookup returned 404.** Get Bundle Target, the `GET` on that same path, normally returns one Bundle Target. It gives 404 when the target was detached or when `target_id` identifies a Bundle Target of a different Bundle, so check both identifiers.

**You created a session with S3 storage and its sandbox did not start.** Do not resend the opening messages. When a session has an `s3_mount` or `s3_object` resource, Create Session (`POST /anthropic/v1/sessions`) with `initial_events` tries to start the sandbox but does not wait. The session is created regardless, and the messages it accepted in `initial_events` are kept.

**You sent events to such a session and the sandbox did not start.** Again, do not resend. Send Events (`POST /anthropic/v1/sessions/{session_id}/events`) tries to start a sandbox when none is running, except when the request contains nothing but `user.interrupt` events. With an `s3_mount` or `s3_object` resource, the request does not wait and succeeds even if the start fails, and accepted messages are retained.